# Design note: what "scope" means in Claude Code plugin listings

A tool that parses `claude plugin list --json` should expect more `scope` values than the `user`, `project`, and `local` that the `--scope` flag normally takes. The possible values depend on how the plugin loads, the same distinction that groups the human-readable output.

* Under `Installed plugins:`, marketplace installs have `user`, `project`, `local`, or `managed`.
* Under `Skills-directory plugins (.claude/skills/*):`, the value is `user` or `project`.
* Under `Session-only plugins (--plugin-dir / --plugin-url):`, it is `session`.
* Under `Synced from claude.ai`, it is `synced`.
* Under `Built-in plugins:`, a group that needs Claude Code v2.1.332 or later, it is `user` or `managed`.

**The `managed` scope is asymmetric.** You can't install a plugin to it, yet you can update a plugin there:

```bash
claude plugin update formatter@my-marketplace --scope managed
```

**Origin also changes `version`.** A marketplace install reports the version Claude Code computed at install. Any other plugin reports the `version` in its manifest, or the string `unknown` when the manifest declares none.

**Some fields exist only for some installations.** The `projectPath` field names the project an install belongs to and appears for `project` and `local` scope only. The ISO timestamps `installedAt` and `lastUpdated` are limited to marketplace installs. So is `projectEnabled`, which requires v2.1.285 or later and reports whether the project's shared `.claude/settings.json` turns the plugin on. That is a narrower question than the one answered by `enabled`, which reflects your merged settings.